`asStringOrThrow()` is the last link in the chain that reads a Claude Managed Agents event id in the Anthropic Java SDK (beta). Session events come in several variants, so the shared `id` field is taken from the raw JSON. `event._json().orElseThrow().asObject()` gives an `Optional<Map<String, JsonValue>>`; unwrapping it and getting `"id"` leads to the value that becomes a string.

```java
Optional<Map<String, JsonValue>> obj = event._json().orElseThrow().asObject();
var id = obj.orElseThrow().get("id").asStringOrThrow();
```

These two lines apply to past events from `list(...)` and to live events from `streamStreaming(...)` alike.